Because clinical trial protocols are high-stakes, complex documents that draw on several disciplines, consulting biostatisticians, regulatory affairs specialists and clinical trial experts is essential even when software drafts the text. A generated protocol is not medical, legal or regulatory advice, and it cannot stand in for legal review, an FDA Pre-Submission meeting or review by a professional biostatistician. This is the position taken in the README disclaimers of the Clinical Trial Protocol skill, part of the anthropics/healthcare repository.